# How to run the parametric check in design-space-explore

The design-space-explore skill, part of Anthropic's Claude for Manufacturing plugin, generates design variants from a CAD model. Its parametric check establishes which parameters are *driving*, meaning that other geometry regenerates when they change. The skill gives Claude the procedure below.

**Timing.** Run the check before generating any variants. The rest of the skill takes for granted that the model can do what it is about to be asked, and this step finds out whether that is so.

**For each parameter the engineer named:**

1. Read the current value and confirm that it exists as an actual model parameter. A dimension typed into a sketch that happens to look similar does not count.
2. Test whether a change to the parameter regenerates dependent geometry. Where the CAD tool supports it, the test can be a small probe change followed by a revert, in place of a destructive test.
3. Write the outcome to the `parametric_check` block. A confirmed parameter goes under `driving_parameters`. One that was asked for but does not drive geometry goes under `requested_not_driving`.

**Once, for the whole model:**

4. Look for external references, which are references to geometry in another document, such as an assembly context or a derived part. They can break silently when a parameter change propagates through them. Record `external_references_present`, and warn the engineer about them before generating.

**Whatever the outcome:**

5. Set `parametric_check.ran` to `true`. This applies even when every parameter checks out clean, because without that record a model that passed cannot be told apart from one that nobody checked.